Months of experiments have left a biotech firm with many abandoned drafts of Claude Code settings. Now Gustavo's update is refused with HTTP 400, and he is puzzled because few of those drafts are in use.

The response from `POST /v1/organizations/claude_code/managed_settings/configuration` shows `settings_document_limit_exceeded` in `error.details.error_code`. In the Claude Code Managed Settings API (beta, Claude Enterprise organizations only), this means the organization has reached its limit of settings documents, and unused documents count toward it.

Gustavo has three ways to make room. An owner can remove unused documents in claude.ai. Deleting an RBAC Group's settings frees a document, and so does clearing the default settings, in both cases only if nothing else uses it. None of these works once the organization has also reached its settings history limit, the cap on stored versions of its settings documents.